Which wins when cost and eval score are judged together: one capable model with well-chosen effort, or several models cooperating? On representative benchmark evals the lone strong model at the right effort came out ahead in each comparison measured, whatever form the team took. A Claude app's workload can differ from those benchmarks, and its developer should always re-measure on its own eval before relying on the pattern. The teams in question are known as multi-model topologies, and the space in which they were compared is the cost-score plane.